**Can a client-written summary coexist with thinking blocks?**

*Our app compacts conversations itself. I heard any history change invalidates thinking blocks on Claude Fable 5.1, so is client-side compaction impossible?*

It remains possible. One approach is to throw away the whole history and send only two things: a single summary message and the new user turn. Add nothing else from the old conversation.

This works because the Claude API's prefix check applies to thinking blocks you replay, passing each one only if everything before it is unchanged. With the history fully replaced, no thinking blocks carry over, so none can fail. Claude Fable 5.1 then thinks afresh on the compacted conversation.

Summarizing older turns in place is a different pattern: it fails the prefix check and invalidates the prompt cache from the changed point onward.